Pressing `←` in Claude Code can move a session to the background, and messages you queued while Claude was working travel with it. Claude reads them in the background session in the order you sent them. Some entries can't make the move: commands, `!` shell commands, and certain messages, such as one with an IDE selection attached. If any of these is queued when you press `←`, the session remains in the foreground and Claude Code shows a notice that begins `Cannot open agents`.